**Q: My Managed Agents session on Bedrock is already running and I'd like to give it one more tool. Can I just send the new tool, and what else can be changed at this point?**

Sending only the new tool would drop the others. In Claude Managed Agents on Amazon Bedrock (beta), a mid-session agent configuration update uses `BetaManagedAgentsBedrockSessionAgentUpdate`, and only `tools` and `mcp_servers` are updatable. The update is a full replacement: the array you provide becomes the new value. To keep existing entries, GET the session, modify the array, and POST it back:

```
GET  /anthropic/v1/sessions/{session_id}
POST /anthropic/v1/sessions/{session_id}
```

For your case, append the extra tool to the `tools` array you retrieved and send the whole array.